Hana writes an internal changelog for a game studio, turning raw settings events into readable sentences. Two entries both mention browsing Claude artifacts, and her first draft merged them into a single line: "artifact browsing changed".

They describe different settings. In the Claude Compliance API feed (`GET /v1/compliance/activities`), each `ClaudeOrganizationSettingsUpdated` activity has an `updates` array, and the `type` tells the two apart. `artifact_public_browsing_enabled` covers the setting that lets members browse public artifacts and their creators in Explore. `artifact_shared_browsing_enabled` covers the setting that lets members browse a list of the artifacts shared across the organization.

So her changelog needs two labels, one for public artifacts in Explore and one for the organization's own shared list. Each entry reports `previous_value` and `current_value` as optional booleans, either of which may be null.